**Q: Can I give one team different settings in Claude for Government? I looked for our team on the Config page and don't see it.**

Yes, through a directory group, which is a group that your identity provider has pushed to Claude for Government over SCIM. Besides setting values for a whole tenant or organization, Config lets you set values for a directory group's members.

Open **Settings > Config** in the admin portal and choose the group in the scope bar, the control that says whose settings you are editing. Groups appear in the scope bar only once your directory has pushed them, so if your team is missing, check that your identity provider has pushed that group. Some settings can't be set for a group, including those that only a tenant administrator can set.